**We brought our own CA and server certificate to a Helm install of a Claude Enterprise MCP tunnel. Does the stock `delete secret` command clean those up?**

Not unedited, since it names only two Secrets:

```bash
kubectl -n mcp-tunnel delete secret mcp-tunnel tunnel-connect
```

List what exists with `kubectl -n mcp-tunnel get secrets`, then change the command to name each one you found for the departing install:

- `tunnel-ca`: your own certificate authority (CA)
- `tunnel-tls`: your own server certificate
- `tunnel-connect`: the connect token
- `tunnel-setup`: the setup token
- `mcp-tunnel`: the CA and server certificate stored by setup

Rely on the listing, because a name changes when you replace a connect token or your own CA. Use the departing install's own cluster context and name.